Material, semi-finished goods, competing manufacturing orders (MOs) and capacity are the reasons an MO can be flagged as at risk in a production planner's Infor M3 work. Showing which MOs are at risk, giving the reason, and presenting options to fix each is the job of m3-production-planner, included in the Infor Industry AI for Claude plugin.